Mock interviews on a coding-practice site run long, and the Go service behind them calls Claude through `client.Messages.New` with `anthropic.MessageNewParams`. Asked to keep the history under control, a developer wonders how much of that call has to change.

Compaction (summarizing into a compaction block) and context editing (clearing old tool results or thinking) are in beta, so the Anthropic Go SDK offers them on its beta surface. Three things move:

- The method becomes `client.Beta.Messages.New`.
- The parameters become `anthropic.BetaMessageNewParams`, which has the `ContextManagement` field where the edits are listed.
- The stored history becomes a `[]anthropic.BetaMessageParam`.

```go
resp, err := client.Beta.Messages.New(ctx, params) // params is anthropic.BetaMessageNewParams
```

The `Betas` field names the matching beta: `compact-2026-01-12` for compaction, or `context-management-2025-06-27` for the edits that clear tool results or thinking.